`is_error: true` on a `tool_result` block also handles ordering failures in concurrent execution on the Claude API. If an application runs a batch of Claude's tool calls in parallel and one fails because its prerequisite had not completed, the application returns that flag with the natural error message. Claude then reissues the call on its next turn. The error text here is illustrative:

```json
{
  "type": "tool_result",
  "tool_use_id": "toolu_02",
  "is_error": true,
  "content": "File not found."
}
```